The CTO of a small scheduling-software startup has heard that Mythos can hunt for exploitable vulnerabilities, but his company has no access to Mythos. He assumes the capability is out of reach for a team his size.

Chainguard, listed on Claude Marketplace, offers what it calls "Mythos without Mythos access." Teams get the benefit of Mythos vulnerability hunting on their own applications without needing their own access. The arrangement works because the hunting runs through Chainguard's harness: Mythos searches a live build of the customer's application there, and Chainguard builds remediation recommendations for the vulnerabilities that reproduce. The CTO would therefore go through Chainguard, and his startup would not have to obtain Mythos access itself for its scheduling application to be tested this way.